**Worked example: a weekly task and the Make plugin for Claude**

Suppose a user finds that they bring the same summary job to Claude every Monday. Recurring work of this kind is what the Make plugin is meant for: its listing in the Claude marketplace on claude.com says that such work can be turned into Make automations and AI Agents that keep running in the cloud.

**Step 1: install.** The user opens the Make listing, which is headed by the line "Build Make automations and AI Agents from Claude", and chooses "Add to Claude".

**Step 2: match the job to the tools.** Scenarios are the kind of Make object with the most tools in the plugin, ten in all. Judging by their names, they line up with the stages of the job as follows:

- Looking at what already exists: `scenarios_list` and `scenarios_get`
- Building something new: `scenarios_create`
- Working with a scenario's interface: `scenarios_interface` and `scenarios_set_interface`
- Running it: `scenarios_run`
- Switching it on or off: `scenarios_activate` and `scenarios_deactivate`
- Changing or removing it: `scenarios_update` and `scenarios_delete`

**Step 3: check the result in Make.** The listing states that whatever is built from Claude stays visible in Make's visual landscape. The user can therefore look at the Monday automation there, inspect it, and change it at any time, including long after the Claude conversation in which it was set up.